API keys that expire within seven days are the only kind permitted under one Cyber Verification Program (CVP) tier in Claude Console workspaces, and only until February 28, 2027, after which no API keys are allowed. That tier is Defense Access. Workspaces assigned either of the other tiers must have API keys turned off; those tiers are Red Team Access and Specialized Access.